**Q: My create tool just returns "ok" on success. I suspect that's too little for Claude. Am I right?**

Yes. The `build-mcp-server` skill's tool-design reference, part of the `mcp-server-dev` plugin for building MCP servers, warns against returning a bare success with no identifier. Its example is exactly yours: after a create, `"ok"` leaves Claude unable to reference what it made. A short confirmation that includes the ID, such as `"Created issue #123"`, is what the reference recommends for mutations.

Two other return shapes are on the same list of things an MCP tool should avoid. One is raw HTML. The other is megabytes of unfiltered API response; for huge payloads, the reference advises truncating and saying so.